# How to Load and Initialize the Zoom Cobrowse SDK on a Customer Form

These steps follow the quick start in the Form Completion Assistant guide, part of the partner-built Zoom plugin in Anthropic's knowledge-work-plugins repository.

**1. Load the SDK.** Put the loader in the customer page's head. It defines the global `ZoomCobrowseSDK` and inserts a script with `async` set to false. `ZOOM_SDK_KEY` is your app's SDK key, and it forms part of the script URL, which ends in `js/2.13.2`.

```html
<script type="module">
  const ZOOM_SDK_KEY = 'YOUR_SDK_KEY';
  (function(r, a, b, f, c, d) {
    r[f] = r[f] || { init: function() { r.ZoomCobrowseSDKInitArgs = arguments }};
    var fragment = a.createDocumentFragment();
    function loadJs(url) {
      c = a.createElement(b);
      d = a.getElementsByTagName(b)[0];
      c["async"] = false;
      c.src = url;
      fragment.appendChild(c);
    }
    loadJs(`https://us01-zcb.zoom.us/static/resource/sdk/${ZOOM_SDK_KEY}/js/2.13.2`);
    d.parentNode.insertBefore(fragment, d);
  })(window, document, "script", "ZoomCobrowseSDK");
</script>
```

**2. Mark the sensitive inputs.** Add `class="pii-mask"` to every field that support agents should not see.

```html
<input name="routingNumber" class="pii-mask" placeholder="Routing Number">
```

**3. Write the settings.** The quick start lets the agent annotate, so fields can be highlighted, and turns customer annotation off. The `piiMask` block uses the `custom_input` mask type and points `maskCssSelectors` at the class from step 2.

```javascript
const settings = {
  allowAgentAnnotation: true,
  allowCustomerAnnotation: false,
  piiMask: {
    maskType: "custom_input",
    maskCssSelectors: ".pii-mask"
  }
};
```

**4. Initialize and keep the session.** Pass the settings and a callback to `ZoomCobrowseSDK.init`. The callback receives `success`, `session` and `error`. When `success` is true, store the session object and attach event handlers to it with `session.on(...)`.

```javascript
let sessionRef = null;

ZoomCobrowseSDK.init(settings, function({ success, session, error }) {
  if (success) {
    sessionRef = session;
    session.on("agent_joined", () => {
      showBanner("Support agent is now helping you");
    });
  }
});
```

`showBanner` is called in the quick start without being defined there.